`ListResourceTemplatesResult` is what a Model Context Protocol (MCP) server returns for `resources/templates/list` in the 2026-07-28 schema. Its required fields are `resultType`, `ttlMs`, `cacheScope` and `resourceTemplates`, an array of `ResourceTemplate`. The pagination token `nextCursor` and the metadata field `_meta` are optional, and additional keys are allowed.

```typescript
interface ListResourceTemplatesResult {
  _meta?: ResultMetaObject;
  resultType: string;
  nextCursor?: string;
  ttlMs: number;
  cacheScope: "public" | "private";
  resourceTemplates: ResourceTemplate[];
  [key: string]: unknown;
}
```